Forty NVIDIA BioNeMo skills for biomolecular research are collected in a single plugin in the Claude plugin marketplace. The count of 40 comes from the plugin's listing on claude.com, which also credits NVIDIA BioNeMo as the maker. The plugin holding these skills is called the NVIDIA BioNeMo Agent Toolkit.